**Segmentation fault on AuthSDK**

The segmentation fault on AuthSDK is a crash seen with the Zoom Meeting SDK on Linux. The Zoom plugin's Linux reference attributes it to an OpenSSL version incompatibility, since the SDK needs OpenSSL 1.1.x. Its fix for Ubuntu downloads the package `libssl1.1_1.1.1f-1ubuntu2.20_amd64.deb` from security.ubuntu.com and installs it with `sudo dpkg -i`.

```bash
cd /tmp
wget http://security.ubuntu.com/ubuntu/pool/main/o/openssl/libssl1.1_1.1.1f-1ubuntu2.20_amd64.deb
sudo dpkg -i libssl1.1_1.1.1f-1ubuntu2.20_amd64.deb
```